**Who posts the stop signal by default**

When your loop body is done with a claimed work item, the SDK work poller for Claude Managed Agents self-hosted sandboxes (beta) posts that item's stop signal for you. This happens without any configuration in Python's `work.poller()`, TypeScript's `new WorkPoller()` and Go's `environments.NewWorkPoller()`. The behavior comes from an option that is on by default and can be disabled: set `auto_stop` to `False` in Python, `autoStop` to `false` in TypeScript, or `AutoStop` to `param.NewOpt(false)` in Go.